**Q: Once a Claude Managed Agents task finishes, does its transcript vanish by itself? And is there any setup that counts as zero retention?**

It stays. Sessions in Claude Managed Agents (beta) are stateful resources, and their transcripts persist until you delete them. You can delete sessions through the API at any time, and files you uploaded are deleted separately.

Claude Managed Agents is not eligible for Zero Data Retention (ZDR), because conversation history, sandbox state and outputs are stored server-side. There is a single exception: self-hosted Managed Agents under Legacy ZDR. Self-hosted Claude Managed Agents means the whole service runs on your own infrastructure and you store that data yourself. Don't confuse it with a self-hosted sandbox, which is a different option.